**The Microsoft Foundry default model in Claude Code 2.1.354**

On Microsoft Foundry, the model that Claude Code uses by default became Sonnet 5.6 on December 21, 2026, in release 2.1.354. Users who had not deployed that model had a step to take. They could deploy `claude-sonnet-5-6`, or they could point Claude Code at a model they did have deployed by naming it in the `ANTHROPIC_DEFAULT_SONNET_MODEL` environment variable.